**Decision guide: which control limits where Claude Code writes?**

To decide how to confine writes in Claude Code, start by asking what performs the write.

**The write comes from Write, Edit, or NotebookEdit.** Set `permissions.blockWritesOutsideWorkingDirectories`. These three tools then refuse any path outside your working directories and remain within the project.

**The write comes from a shell command.** The setting does not reach shell commands. Anthropic's changelog says to use sandboxing to limit where shell commands write.

**The write comes from an MCP tool or a hook.** Neither falls under `permissions.blockWritesOutsideWorkingDirectories`, so do not count on the setting to stop these writes.

Two further questions determine whether and how you can use the setting.

**Which version are you running?** You need Claude Code 2.1.314 or later. An installation on an earlier version has to be updated first.

**Is the setting for a whole organization?** An organization can deploy it in managed settings.

As an example, take a developer who wants both file edits and shell commands kept away from paths beyond the project. One control is not enough. After confirming that Claude Code is at 2.1.314 or later, the developer sets `permissions.blockWritesOutsideWorkingDirectories` to handle Write, Edit, and NotebookEdit, and uses sandboxing to limit where the shell commands write.